The `breakdown-to-next-report` skill in Anthropic's Claude for Manufacturing plugin keeps its diagnosis advisory throughout, and nothing in it writes to a system. Its output is a draft that the technician applies, never an automatic ticket update. The skill's stated reason is that the write scope of a CMMS (computerized maintenance management system) connector for closing or updating work orders is unconfirmed; for Limble, its worked example, that scope is not public.